The sole in-house lawyer at a company that sells in several countries wants to know which new laws are on the way and which of them deserve attention first. News alerts arrive out of order and rarely say where the text comes from.

Claude for legal teams includes a legal artifact, a ready-made and editable template, for tracking what's coming and when. He describes what the company does and where it operates. Claude then places upcoming laws and regulations on a timeline grouped by topic. It scores each one for its impact on the business, which helps him rank them, and it links every development to its official source so he can read the primary text himself.